Programmatic tool calling on the Claude API lets one script, written by Claude and run in a code execution container, do work that would otherwise be spread across many model turns. Take a budget compliance check covering 20 employees. The script performs all 20 lookups, filters the results, and returns only the people who exceeded their limits. Traditional tool use would need 20 separate model round trips and would bring thousands of expense line items into context. With the script, Claude reasons over a few lines in place of hundreds of kilobytes.